An alert arrives at a freelance invoicing service: the platform could not renew one user's OAuth access to their accounting system. The developer's handler reacts identically to every such alert and has no way of telling the causes apart.

Claude Managed Agents (beta, header `managed-agents-2026-04-01`) provides a diagnostic call for `mcp_oauth` credentials stored in a vault, the per-user collection of credentials. After a `vault_credential.refresh_failed` webhook event, send `POST /v1/vaults/{vault_id}/credentials/{credential_id}/mcp_oauth_validate`, or use the Python SDK:

```python
validation = client.beta.vaults.credentials.mcp_oauth_validate(
    credential.id,
    vault_id=vault.id,
)
print(validation.status)  # "valid", "invalid", or "unknown"
```

TypeScript names the method `client.beta.vaults.credentials.mcpOAuthValidate(...)`. The right response depends on the error type. A status of `invalid` means prompting the freelancer to re-authorize, `unknown` means waiting and retrying after a transient error, and `valid` means the token works and nothing needs doing.